"Update a Telemetry Destination", a beta operation of the Claude API, can reverse every automatic disable of a telemetry destination: the update sets `state` to `enabled`. If the update instead sets `disabled` on a destination that is already disabled, the destination keeps the reason that was recorded for its disabled state.

```
POST /v1/organizations/telemetry_destinations/{destination_id}
```